**The `/cwc-fix` Command in Agent Battle**

Agent Battle is a 45-minute workshop on Claude Managed Agents, kept in the GitHub repository anthropics/cwc-workshops. It is a workshop demo and is not maintained. A participant configures an agent, and Anthropic's cloud runs it to drive a local Minecraft bot over MCP. For breakdowns in the middle of a session, the repository includes `/cwc-fix`, defined in `agent-battle/.claude/commands/cwc-fix.md` with the description "Figure out why the Agent Battle stack isn't working and fix it". Its instructions direct Claude to diagnose and repair the infrastructure while leaving the participant's `AGENT` config alone.

Evidence comes before action. Claude is told to run every part of a health check and only then reason from the results. The check has five parts: the running processes (`java` with `server.jar`, `node` with `bot.js` or `server.mjs`, and `cloudflared`), the bot's local state at `http://localhost:8088/state`, the relay registration, the event server's leaderboard endpoint, and recent errors in `/tmp/mc-server.log`, `/tmp/mc-bot.log` and `/tmp/event-local.log`.

Three prohibitions bound the repair work. First, `AGENT["system"]` and any other config the participant edited must not be changed, on the grounds that the fault lies in the infrastructure and not in their agent. Second, `bot/`, `harness/`, `event/`, `setup.sh` and `host.sh` may not be edited, which the command attributes to workshop rules. When Claude finds a real bug in one of them, it is to describe the bug, and the facilitator can fix it upstream. Third, the value of the participant's `ANTHROPIC_API_KEY` must never be echoed into the chat.